Running Terraform by hand against a configuration with an aliased admin block and a default Anthropic provider block calls for a check of which `ant` profile is active. The default block, used by every resource without a `provider` line, takes that profile, and it should be a Claude API workspace login. Select it with the first command, or use the second when no `default` profile exists:

```bash
ant profile activate default
# If there is no profile named default:
ant auth login --profile default
```